The kind of job decides which of three entry points to use for Anthropic's Chrome extension. A developer testing a site they are building goes through Claude Code. Someone whose longer job includes browsing as a single step goes through Claude Cowork. When the current page holds all the work and nothing else has to be open, the side panel is the fit. All three lead to Claude in Chrome.